With AWS credentials in hand (access key ID, secret access key and session token), a developer stops a dream, the job that reorganizes a memory store, by signing the curl request with `--aws-sigv4`. The workspace goes in `anthropic-workspace-id` and the token in `x-amz-security-token`. This is how Claude Platform on AWS exposes the Cancel a Dream endpoint of the Dreams API, which is in research preview.

```bash
curl https://aws-external-anthropic.$AWS_REGION.api.aws/v1/dreams/$DREAM_ID/cancel -X POST \
    --aws-sigv4 "aws:amz:$AWS_REGION:aws-external-anthropic" \
    --user "$AWS_ACCESS_KEY_ID:$AWS_SECRET_ACCESS_KEY" \
    -H "x-amz-security-token: $AWS_SESSION_TOKEN" \
    -H "anthropic-workspace-id: $ANTHROPIC_AWS_WORKSPACE_ID" \
    -H 'anthropic-version: 2026-10-21' \
    -H 'anthropic-beta: dreaming-2026-04-21'
```